To control where access tokens come from when calling Claude Models on Google Cloud (Anthropic managed), hand the SDK client a function that returns one. It gets called for each request, so build caching and refresh into it. In Python, with `get_token` as your own function:

```python
from anthropic import AnthropicGoogleCloud

client = AnthropicGoogleCloud(token_provider=get_token)
```

The equivalents of `token_provider` are `.bearerTokenSupplier()` (Java), `Auth::token_provider()` (Rust), `GoogleCloudClientOptions.TokenProvider` (C#), `tokenProvider` (PHP), and `bearerTokenProvider` (TypeScript).